**Clicks or scripts: two routes to a registered CMEK key**

Customer-managed encryption keys (CMEK) on Claude Platform on AWS can be set up by hand or with automation, both in AWS and in Claude. Either route starts from a custom key policy that you wrote beforehand.

| Task | By hand | Scripted |
| --- | --- | --- |
| Create the KMS key | AWS KMS console, **Customer managed keys**, **Create key** | `aws kms create-key` |
| Supply the policy | Replace the whole policy at **Edit key policy** | `--policy file://key-policy.json` |
| Get the key ARN | Open the new key and copy it | Read `KeyMetadata.Arn` in the output |
| Add the key in Claude | **Add key** in the Claude Console | API endpoints |

The required key is symmetric, is used to encrypt and decrypt, has KMS as its key material origin, and is a Single-Region key. Anthropic does not accept multi-Region keys.

In the wizard, two permission steps stay empty. Key administrators, key users and **Other AWS accounts** get no entries, because the custom policy already covers account admin control and the needed access.

With the AWS CLI, the policy is saved as `key-policy.json` and passed in one command:

```bash
aws kms create-key \
  --region <REGION> \
  --description "Anthropic CMEK" \
  --key-usage ENCRYPT_DECRYPT \
  --policy file://key-policy.json
```

To register the key by hand, sign in to the Claude Console through AWS and open **Encryption keys** on the Data retention page, choosing **Organization** from the top dropdown if it isn't visible. The **Add key** form takes a **Display name** and the **KMS key ARN**. Attaching the key to a workspace can also be scripted.